**Q: I ran my first eval and Claude's answers are far longer than I wanted. I assumed a short prompt would get short answers. Did I break something?**

Probably not, because a short prompt does not ask for short answers. The starting prompt in the Python evaluation pipeline of the Claude Academy course "Claude with Amazon Bedrock" is only this:

```python
prompt = f"""
Please solve the following task:

{test_case["task"]}
"""
```

It includes no formatting instructions, so Claude will likely return more verbose output than you need. The course keeps the prompt extremely simple at first and refines it in later iterations of the evaluation. Lengthy outputs in your first set of results are expected while the prompt has no formatting constraints.